# Briefing: Machine Mail and Security Codes in Inbox Digests

**Subject.** `small-business/shared/gmail-inbox-traps.md`, a shared file in Anthropic's Small Business plugin in the GitHub repository anthropics/knowledge-work-plugins, lists three traps for skills that read Gmail: label queries by ID that silently return nothing, an inbox dominated by machines, and reproduced authentication codes. Together they account for confidently wrong reports and for leaks. The second and third meet in any digest of the inbox.

**What fills the inbox.** The guide sorts machine mail into two layers and warns that excluding the obvious storefront sender does not clear it. The first layer is storefront and processor mail, with notices of orders placed, payments received, payouts sent and refunds issued. The second holds SaaS onboarding drips, product newsletters, ad-credit promotions, sign-in notifications and one-time password mail. Authentication codes thus arrive mixed in with routine noise.

**How a digest treats authentication mail.** The skill classifies these messages as handled and counts them. It never quotes the subject or the snippet, never includes the body, and never follows or reproduces the link. Where a mention is unavoidable, the category alone is given. The guide's example line reads:

```
Handled (14) — 6 newsletters, 5 platform notices, 3 sign-in and security codes
```

**Why the destination matters.** In the guide's words, the rule "hardens as the output travels." A code shown in chat is already bad. One placed in a Slack post or a saved document is worse, since it lasts beyond the conversation and can be read by people who never took part in it. For that reason the strictest reading of the rule applies to outward writes.